**Who can reach Anthropic's support team**

When the AI support agent cannot help, a Claude organization may let designated members contact Anthropic's support team, through the admin setting "Message the Anthropic team". A second option, "Always include admins and owners", puts admins and owners in that group automatically. The Claude Compliance API exposes both in the effective settings at `GET /v1/compliance/organizations/{organization_id}/settings`: automatic inclusion is `support_contact_always_include_admins_owners`, and the ability to contact the team is `support_contacts_enabled`.